Claude artifacts can be edited by hand, which suits a small fix such as a word or a number. In a deck, doc or design, the user clicks into it and types, drags or resizes. In a sheet, the user clicks a cell and types. On a whiteboard, the user rearranges what's there. Claude Docs, Slides and Design are on every plan, while Claude Sheets and Claude Whiteboards are in beta on paid plans (Pro, Max, Ultra, Team, Enterprise).